**Q: Which `tool_choice` types are off limits on Claude Fable 5.2? Reviewing a pull request and want to know what to flag.**

Flag `any` and `tool`. Those are the two `tool_choice` types that force tool use, and Claude Fable 5.2 (`claude-fable-5-2`) answers a request containing either one with a 400 error. Switching from `tool` to `any`, or the reverse, won't help, because both count as forced tool use and both are rejected the same way. If the pull request sets either type on a call to this model, ask the author to remove it. Anthropic's "Thinking and tool choice" guidance covers the topic in more depth.